**I heard there's a Code with Claude session about CyberAgent where someone from MG-DX talks about rebuilding how they develop software around AI. Have I got that right, and who is the speaker?**

Yes, that's right. The Code with Claude session on CyberAgent features the tech lead of MG-DX. According to the session's description, the tech lead shares how they redesigned their development process around AI "as a default assumption," meaning that AI is taken as a given in the way the process is designed. The description sets this talk against the background of CyberAgent having driven the adoption of AI agents, including Claude Code, across its organization without top-down mandates.